**Q: Our agency hasn't turned on exporting between computers. My new machine arrives Monday, so can I start chatting with Claude on it and have IT bring my old data over later in the week?**

Hold off on using Claude there. When a Claude for Government organization doesn't allow export and import between computers, the way to move Claude Desktop data is to ask your IT administrator to copy it. That copy replaces any Claude Desktop data already on the new computer, so chats you start there on Monday would be overwritten. Have IT do the copy first, then begin working. An **Export…** button under **Settings > Import & export** is the sign that an organization does allow members to move data themselves.